**I stored a Claude Tag credential's ID and search the Activity Feed with it in `credential_id`. Will that catch a rotation too?**

It can miss one. For `ccr_agent_proxy_credential_created`, `ccr_agent_proxy_credential_updated`, and `ccr_agent_proxy_credential_deleted`, the Bundle credential's `id` is in `credential_id`, so your search works.

`ccr_agent_proxy_credential_rotated`, recorded when a secret is replaced outside the Claude Tag API, holds two IDs. Its `credential_id` is the `id` after the change, and `previous_credential_id` is the `id` before it. Search `previous_credential_id` for the value you stored, then save that event's `credential_id` for later searches. The Claude Tag API is in beta and limited to Claude Enterprise organizations.